**Worked example: reading the output of a VoyageAI embedding call in Python**

A developer building search over documents for a Claude API application wants to see what a text embedding looks like. A text embedding expresses the meaning of some text in numerical form, so that a computer can treat words and sentences mathematically. With a VoyageAI API key in the project's `.env` file, the developer embeds one sentence using the `voyage-3-large` model:

```python
from dotenv import load_dotenv
import voyageai

load_dotenv()
client = voyageai.Client()

def generate_embedding(text, model="voyage-3-large", input_type="query"):
    result = client.embed([text], model=model, input_type=input_type)
    return result.embeddings[0]

embedding = generate_embedding("I'm very happy today!")
```

The sentence goes into the embedding model inside a list, as `[text]`, and `result.embeddings[0]` comes back as a long list of floating-point numbers. That list is the embedding. Every number in it falls between -1 and +1, and the numbers stand for different qualities or features of the input.

The developer then asks which position in the list holds the happiness of the sentence. That question has no precise answer. Each number is essentially a score for some quality of the text, but what any given number represents is not precisely known. The embedding model learns the meaning of each dimension during training, and humans can't interpret those meanings directly. Descriptions such as "how happy the text is" or "how much the text talks about oceans" are conceptual examples that help in picturing an embedding, and they are not real labels for positions in the list.